**How to cut off a lost or stolen device from Claude Code Remote Control**

These steps apply when Trusted Devices is turned on. That setting, offered on Pro, Max, Ultra, Team, and Enterprise plans and off by default, requires a verified device before anyone can view or steer Remote Control sessions, which are Claude Code sessions on your machine driven from another device.

*If you can still sign in to Claude:*

1. Open account settings at claude.ai/settings/account.
2. Select **Log out of all devices**.
3. Sign in again.
4. Look in the **Trusted devices** section, where each enrolled device appears with its name, platform, and enrollment date. If the missing device is still listed, remove it.

Removal revokes the device's credential immediately. It is not a permanent ban, because a removed device can re-enroll later.

*If you cannot sign in:*

Ask an admin of your organization to use **Sign out everywhere** in the admin console. That action revokes every session and every enrolled device for you, including the ones you still hold, so you re-enroll those afterward.

*If a browser you used is not in the list:*

Some browsers, such as Chrome, can bind a sign-in to a key stored on the computer through Device Bound Session Credentials. When claude.ai accepts that key, the browser can enroll in the background, and it might never show under **Trusted devices** or produce an enrollment email. The control for ending that browser's access is the **Where you're logged in** list, also in account settings. Log the browser out there.